Charts comparing prompt versions helped a Claude-based wildlife-tour Q&A team settle several arguments. Now they want that richer results page to be buildable straight from their repository, and they ask what it would take.

They have been using the claude-api skill's full eval report viewer, which has a Summary chart, diff drawers for variants and a Transcripts tab. It consists of `build-report.mjs` together with its `lib/` directory, about 1 MB in total. Both can be bundled into the eval directory committed after `/claude-api build-eval`, but only when those files are actually on disk.

The check is whether `build-report.mjs` exists under the skill's `shared/evals/report` directory. If it does, copy it along with `lib/`. If it does not, the self-contained option is `shared/evals/report/build-report-lite.mjs`, which is 15 KB with no dependencies and links to trace files in place of click-through transcripts.